**Keeping `claude -p` running when `~/.claude.json` is damaged**

A damaged `~/.claude.json` would make a `claude -p` run of Claude Code exit. Version 2.1.348, released December 15, 2026, offered an opt-in way around that outcome: the run could put back the most recent backup of the file that was still good, instead of stopping. Turning on this recovery meant setting the variable `CLAUDE_CODE_RESTORE_CONFIG_FROM_BACKUP`.